Sonnet and Haiku support for task budgets comes down to three models: Claude Sonnet 5.6, Claude Sonnet 5.5 and Claude Haiku 5.5. Task budgets are a Messages API beta that gives the model an advisory token total for an agentic loop. All three models are listed wherever the feature is offered: the Claude API, Claude Platform on AWS, both Claude Models on Google Cloud offerings and both Microsoft Foundry hostings, including the one on Azure. Any other Sonnet or Haiku model falls outside the supported list.